Dmitri leads a team building a customer-service agent for a furniture company. He wants reviewers to be able to read what the agent did on each run, and he needs to know what to ask other departments for.

Anthropic's article "Don't let infrastructure slow down your agent build" (December 14, 2026) calls this an observability platform. It holds transcripts, the record of each tool call, what came back and what the agent decided next. The week-one request has three parts: approved storage for transcripts, a policy on who can see them and how long they're kept, and a place to host the platform.

Compliance and platform teams usually own this request, and transcripts contain whatever the agent read. Anthropic names two things that can slow it down: deciding how sensitive the transcripts are and getting approval to deploy.